With a small team and a long roadmap, a startup CTO has to choose what to write in-house and what to adopt ready-made for her agent product.

The Cresta team recommends focusing on your unique advantages. While building Conductor, its agent builder, Cresta drew a hard line. On one side sat the expertise only Cresta could bring: its conversation data and its understanding of customer experience. On the other sat what it could take off the shelf from the Claude Agent SDK, which serves Conductor as a general-purpose harness for gathering context, calling tools, and writing and running code. Cresta refused to build anything on the wrong side of that line.

Xiangru Chen, VP of Engineering at Cresta, gave the reason: "That lets us put our engineering investment where Cresta creates the most durable customer value." The CTO can sort her roadmap into the same two columns.